What does the IP Legal plugin in the Claude marketplace actually cover?

IP Legal is a plugin for intellectual property practice, listed at claude.com/marketplace/plugins/ip-legal. On the screening side, it runs first-pass trademark clearance and freedom-to-operate triage, and it screens invention disclosures for initial patentability. For enforcement, it drafts and triages cease-and-desist letters and DMCA takedowns, covering both the sending side and the responding side. It also checks open source compliance, reviews IP clauses, and tracks registrations and renewal deadlines. Several of these jobs are deliberately preliminary: the clearance work is a first pass and the freedom-to-operate work is triage.